**Carrying the toolset from Claude's call through to your reply**

A `tool_use` block named `screenshot` or `navigate` refers to a member of the computer use or browser use toolset on the Claude API, and it also says which toolset it belongs to: `"computer"` or `"browser"`. Your dispatcher should read that value along with the member name. Keep it after the action runs, because the answering `tool_result` has to include the identical value and is rejected without it. The field holding it on both blocks is `toolset_name`.